The Grafana MCP Server, an MCP server that can be added to Claude from its marketplace listing on claude.com, has tools for incidents and on-call work. They include `create_incident`, `add_activity_to_incident` and `get_current_oncall_users`. As their names show, the first two concern incidents (creating one and adding activity to one), and the third concerns the users who are currently on call.